After every release discussion, engineering lead Jordan writes a recap and pastes it into the company announcements channel by hand. He would like Claude to do the posting.

Claude Tag, Claude working inside Slack channels, can reach other public channels that Claude is a member of. In the public `#team-eng` channel, Jordan asks it to "post a summary of this thread in #announcements", and Claude posts a new top-level message there.

Where he asks decides what Claude can do in the other channel. From a public channel, it can post, reply, or react there. From a private channel or a group DM, it can do none of those. From a one-to-one DM with Claude, it can make new top-level posts only, each after Jordan selects **Approve and post**. So a recap requested in his private leads channel won't be posted.